**Preventing staging Terraform from running against a production Claude workspace**

A configuration meant for staging should fail if someone runs it with a credential that acts in production. The Anthropic Terraform provider offers that failure on the Claude API: copy the staging ID, which starts with `wrkspc_`, from Workspaces in the Claude Console and set it as the optional `workspace_id` argument next to `organization_id`. The credential still decides the workspace, and a mismatch stops the provider with an error. Organization-scoped personal or service account keys differ, because for them the argument names the workspace to act in.